Anil tutors high school chemistry and needs Claude most during exam season. He is thinking of prepaying a large sum for extra usage on his Pro plan and drawing it down over a couple of years.

The purchase date decides whether that plan works. Usage credits, the pay-as-you-go balance for Claude's Pro, Max, and Ultra plans, generally expire 12 months after the purchase date when bought on or after December 7, 2026. That rule covers one-time purchases, usage bundles, and auto-reload purchases alike, and any unused credits are removed from the balance when they expire. Credits purchased before December 7, 2026 don't expire. Expiration dates may vary in certain countries, which the Consumer Credit Terms describe. For a purchase on or after that date, Anil should size it to about one year of use.